**Faster workflows as the stated goal of a Claude marketplace connector**

"Faster, more efficient workflows" is the aim that one Claude marketplace listing gives for bringing a project management tool into Claude. To that end, the listing names specific jobs: a user can coordinate development tasks, plan cycles, follow progress, and create or update issues. The tool in question is Linear, and the listing that makes this claim belongs to the Linear connector on claude.com.